**I'm new to Zoom's contact center SDK on iOS. When my users move from one channel to another, I end up with duplicate sessions or old ones hanging around. What am I forgetting to do?**

Most likely the earlier service is still running. The partner-built Zoom plugin for Claude, found in the GitHub repository anthropics/knowledge-work-plugins, describes this under "Duplicate or Stale Channel Sessions" in the iOS Common Issues page of its contact-center skill. The cause it gives is a previous service instance left active during channel switches.

The recommended fix has two parts: end the current engagement, and rebuild the service item. According to the page, this applies whenever you change the channel or campaign context, so a campaign change calls for the same handling as a channel change.